The privilege-log-review skill, in the litigation-legal plugin of Anthropic's claude-for-legal repository, gives Claude a script for thin legal research coverage. Claude is to state how many results the research tool returned and then offer the attorney four options: (1) broaden the search query, (2) try a different research tool, (3) search the web, or (4) leave the `[UNCERTAIN]` marker and stop. Under the third option, results are tagged `[web search — verify]` and should be checked against a primary source before anyone relies on them.